# Worked Example: Describing a Weather Server for the MCP Registry

A developer has written a Model Context Protocol (MCP) server for weather and wants it discoverable through the official MCP Registry, which is currently in preview.

**Step 1: Host the code.** The developer puts a package named `weather-mcp` on npm. Code and binaries belong on a package registry such as npm, PyPI, or Docker Hub, because the MCP Registry hosts only the metadata that points to packages.

**Step 2: Check eligibility.** A public npm package is a publicly available installation method, so the server qualifies. A Docker image on a public registry would qualify too. A remote server could qualify by being publicly accessible, meaning not restricted to private networks. Whether the server is open-source or closed-source makes no difference, since the registry supports both.

**Step 3: Choose a name in an owned namespace.** Server names use a reverse DNS format tied to a verified GitHub account or domain. The pattern `io.github.username/server` corresponds to a GitHub account, and `com.example/server` corresponds to a domain. Through this namespace authentication, nobody but the legitimate owner of the account or domain can publish under that namespace, which ensures that servers come from their claimed sources.

**Step 4: Describe the server.** Metadata uses the standardized `server.json` format, which contains:

- the unique name, in the style of `io.github.user/server-name`
- the location, here an npm package name (a remote server URL is another possibility)
- execution instructions, such as command-line args and env vars
- other discovery data, such as a description and server capabilities

**Result.** Metadata in the MCP Registry can map the "weather v1.2.0" server to `npm:weather-mcp`, while npm continues to host the package.